**Q: Endgame plugin for Claude: it's just a connector, right? No skills?**

No, it includes both. The Endgame plugin in the Claude marketplace comes with one connector, named Endgame, which connects to app.endgame.io. It also includes seven skills, each covering one kind of customer or prospect task:

- `account-brief` produces account briefs.
- `call-review` reviews calls.
- `customer-evidence` finds, evaluates and packages customer evidence.
- `meeting-follow-up` generates follow-up after meetings.
- `meeting-prep` prepares a user for meetings.
- `pipeline-review` reviews active pipeline.
- `stakeholder-map` builds or updates stakeholder maps.

Six of the seven skill descriptions on the listing open with the job and then give the kinds of user requests the skill is meant for, and the seventh follows the same pattern.